Treating a `null` workspace as proof that an API key spans all workspaces is a mistake on version `2023-06-01` of Anthropic's Admin API, because a key in the Default Workspace has the same `null` in `workspace_id`. On version `2026-10-21` the two cases look different: the Default Workspace key comes with its workspace's real ID, and the all-workspaces key is typed `organization` with no ID. The field that carries this distinction is `scope`.